**Q: What has Cursor's CEO said he values about working with Anthropic?**

A: Michael Truell, co-founder and CEO of the AI-native coding platform Cursor, pointed to the company's commitment to principles. Anthropic's Problem Solvers page, a set of conversations between founders and Anthropic engineers, quotes him: "One of the things we really appreciated about Anthropic is how committed the company is to principles. It extends to how you serve customers." He names it as one of the things Cursor appreciated, and he ties it to the treatment of customers. According to Anthropic, Cursor worked with it for most of the two years in which Cursor grew from 15 people to 700.